Anthropic Interviewer is a research survey tool on Claude Free, Pro and Max, and for sessions completed in December 2025 Anthropic puts the survey responses to three uses. It uses them to conduct research, to improve its models and services, and to publish its results. All three uses take place in accordance with how Anthropic uses Feedback data. Sessions completed after March 23, 2026 are described separately in the Anthropic Privacy Center.